**Reply to a colleague: "Why didn't your app wait for review?"**

Hi Tomás,

You noticed that our Sign in with Claude app went live the moment I published it, while yours won't even submit. Both outcomes are expected. The feature is in beta, so details can change, but this is how it currently works.

Ordinarily, you publish the OAuth app from the Claude Console, its status becomes **In review** unless Anthropic approves it at once, and only an **Active** result opens it to any Claude user.

My organization is invoiced by Anthropic. Under invoiced billing, publishing is enough to make the app live, and later changes to it need no review.

Your organization's default workspace is in the EU. From there the Console is unable to send an app for review, and it can't send a change for review either. Switching workspaces won't help, since reviews can be sent only from the default workspace. Contact Anthropic support: https://support.claude.com/en/articles/9015913-how-to-get-support.

You also asked about two other projects:

- **The dashboard for your own staff.** If only members of your Console organization sign in, the app needs no review to go live. Select your organization under **Who can link** on the **Settings** tab and save. Members can still sign in while a change is being reviewed. Opening the app to other people later, however, can stop members from signing in until Anthropic approves it.
- **The product that offers Linked billing as well as sign-in.** Test and publish that one by the Linked billing instructions. The sign-in rules continue to apply to it.

Regards,
Ines